The size gauge in a transit route-planning agent suddenly reads far lower than the conversation's length suggests, and its developer suspects undercounting. The drop appeared right after trimming rules were added to the token counting request.

The count is correct; it measures something different now. When a Claude API token counting request includes `context_management` (context editing, beta header `context-management-2025-06-27`), the top-level `input_tokens` gives the prompt size after the edits have been applied. The size before any clearing is one level down, at `context_management.original_input_tokens`:

```json
{
  "input_tokens": 25000,
  "context_management": {
    "original_input_tokens": 70000
  }
}
```

In this sample the untouched history is 70,000 tokens and the edited prompt is 25,000. A gauge for the full history should read `response.context_management.original_input_tokens` in Python, and a gauge for the edited prompt should read `response.input_tokens`.